Searching the Claude Console for a "redeem" button got a museum's web developer nowhere. She is writing an audio-guide script generator on the Claude API, she is an Owner on the museum's Claude Team plan with the Admin role in its Console organization, and she wants the plan's monthly credits to pay for the work.

The claim starts on claude.ai, in the plan's billing settings:

1. On a Team plan, open **Organization settings > Billing**. Max and Ultra subscribers open **Settings > Billing** instead.
2. Find the **API credits** section and select the Console organization that should receive the credits.
3. Link it. Linking is how you accept the program terms at anthropic.com/legal/credit-terms.

She should pick the organization where the audio-guide project will live, because she can't change the link herself later. The credits then show under **Promotional credits** at `platform.claude.com/spending/billing`.